A candle maker who sells online and at a small storefront learns that his best scent is gone only when a customer asks for it. His current system is a sticky note on the stockroom shelf.

Claude's Small Business plugin, a bundle of task instructions called skills plus the connectors they read from, includes inventory-planner for this problem. The skill tracks how fast each item sells, gives a warning before an item runs out, and drafts the reorders. Its default tools are Google Calendar, Intuit QuickBooks, NetSuite, Shopify and Square, and customizing the plugin can point it at other tools he uses.

On a Pro, Max, Ultra, Team or Enterprise plan, he adds the plugin in Claude on the web or desktop and connects Shopify and Square. He then asks, "What am I about to run out of?" Claude shows its results before anything sends.